A greenhouse-monitoring product pulls readings from a sensor vendor that expects its secret inside the JSON body of each request. The developer wants the agent's scripts to make these calls without holding the secret, on self-hosted Claude Managed Agents.

An environment variable credential can't fill in a secret there. With such a credential, the sandbox holds a placeholder, and the egress gateway, the `cma-egress` proxy between sandboxes and the internet, inserts the real value into outgoing requests. The gateway does this in request headers alone. A placeholder placed in a request body or in a URL is never replaced.

The approach works if the vendor also accepts the secret in a header. `Authorization` is the one header that the gateway handles by default, and any other header has to be listed, together with `Authorization`, in `egress.swap_header_names`, or in `CMA_EGRESS__SWAP_HEADER_NAMES` in `.env` for the Compose stack.